On Amazon Bedrock (bedrock-runtime), token counting for the Messages API has a short model list: Claude Opus 4.6, Claude Opus 4.5, Claude Sonnet 4.6 and Claude Haiku 4.5. Token counting is the feature that estimates a message's input tokens before it is sent. Other Claude models, for example Claude Opus 4.7 or Claude Sonnet 5, are outside that list. The separately listed Amazon Bedrock platform supports token counting with all models.